A successful response does not prove that the requested effort or thinking value took effect after a refusal moved to another model. An unsupported value drops silently to the fallback model's own default, so nothing in the form of an error flags the change. On the Claude API, where server-side fallback is a beta (`server-side-fallback-2026-07-01`), the way to control the setting for that model is to put the field on its entry in `fallbacks`.